**What exactly is Claude in Chrome, and do I need a particular subscription to get it?**

Claude in Chrome is a Google Chrome extension. It reads the page you are signed in to and then acts on it by clicking, typing and filling in forms, while the decisions about what happens next stay with you. The aim is to cut out the usual routine of copying, pasting and switching between tabs. On subscriptions, you need a paid one, but not a specific tier: Anthropic makes Claude in Chrome available on all paid plans. Someone who isn't on a paid plan would have to upgrade first.